**Q: What counts as a procedure for the procedure-coding skill in anthropics/healthcare, and which part of the chart is Claude supposed to pull it from?**

Anthropic's procedure-coding skill defines its procedures and surgery category as "anything with an incision, injection, scope, repair, or manipulation." It tells Claude to abstract these services from the procedure note, not the plan. That matches a broader rule in the skill that services planned but not performed stay off the list of billable services. If a plan mentions an upcoming scope and no procedure note shows it being done at this encounter, it is not abstracted for coding.